**Pairing `mcp_message` with `get_prompt`**

The Python helper `mcp_message` is applied once per message. An MCP client's `get_prompt(name=...)` call retrieves a prompt from a Model Context Protocol (MCP) server, and the result carries a `messages` list in MCP's format. Running each entry through `mcp_message`, one of the Anthropic SDK's client-side MCP helpers in `anthropic.lib.tools.mcp`, produces messages in Claude API format for `client.beta.messages.create()`. Here `client` is an `AsyncAnthropic()` instance and `mcp_client` is an initialized MCP session.

```python
from anthropic.lib.tools.mcp import mcp_message

prompt = await mcp_client.get_prompt(name="my-prompt")
response = await client.beta.messages.create(
    model="claude-opus-5-6",
    max_tokens=1024,
    messages=[mcp_message(message) for message in prompt.messages],
)
```